A first-year teacher has a fourth grader who keeps missing questions about a class reading, and she wonders whether a graphic organizer is the right help. The English language arts (ELA) reference of Anthropic's `k12-lesson-differentiation` skill, which adapts a lesson into below, at and above proficiency-level versions, puts a different question first. Its rule R3.5 is a foundational literacy prerequisite check, and it applies to grades K–5 only. Before selecting any scaffolds, Claude is told to determine which barrier the below-level student likely faces: a decoding/fluency gap, or a comprehension/vocabulary gap. The order matters because the two gaps require different responses. For this fourth-grade lesson, the choice of organizer therefore comes after the likely barrier has been identified.